After pasting Anthropic's sample markup into a fantasy-football league manager, a developer clicks the new Claude control and gets his own site's not-found page. He wonders whether the link was supposed to hold an Anthropic address. It was not. In Claude Platform OAuth (beta), the `href` of the Claude sign-in button points to the route on your own back end that starts the sign-in. The value `/auth/claude` is what the sample uses, and his server has nothing there yet.

The fix is to implement the route that starts the sign-in and make the `href` match it. With that route served at the sample path, the markup stays as is (logo SVG abbreviated):

```html
<a class="claude-button" href="/auth/claude">
  <svg ...>...</svg>
  Sign in with Claude
</a>
```

If his route lives at another path, the `href` should carry that path.